The security-guidance plugin can be turned on for a whole team's local Claude Code sessions in a repository by declaring it in the project's checked-in `.claude/settings.json`:

```json
{
  "enabledPlugins": {
    "security-guidance@claude-plugins-official": true
  }
}
```

The settings entry is one of two steps. Each teammate also runs the following command once per clone of the repository:

```text
claude plugin install security-guidance@claude-plugins-official --scope project
```

This setup applies to the local sessions that teammates start in that repository.